**Q: I've already signed in to Sentry through the Claude Code plugin. To save a step in Anthropic's Sentry triage quickstart, couldn't I just copy that token out of Claude Code's files and drop it into `.env`?**

Don't. The quickstart's `skill.md`, in `managed-agents/sentry` of the claude-quickstarts repository, rules out both halves of that plan: "Never inspect or copy Claude Code's credential files, and never put a Sentry token in `.env`, the shell environment, or the agent prompt."

Each credential has its own owner. Claude Code owns the Sentry plugin's credential and does not expose it. The scheduled Managed Agent's credential is owned by the vault, the Claude Managed Agents store for credentials, and Anthropic refreshes it. Running `./agents/setup.sh` and approving the grant in the browser creates that vault credential.